**Q: My MCP tool schemas have no `$schema` field, so I figure Claude Code can't validate them against any particular JSON Schema draft. Right?**

It's the opposite. When Claude Code loads an MCP server's tools, input schemas with no `$schema` are checked against the JSON Schema draft 2020-12 meta-schema, just like schemas that name draft 2020-12 explicitly. Failing that check can get the tool excluded.

The schemas that skip this check are the ones declaring some other dialect. They aren't exempt from everything, however. The property-name rule covers them too: each top-level property name must be 1 to 64 characters long and contain only ASCII letters, digits, `_`, `.`, and `-`.